**What may Claude do in a browser for this organization?**

The Claude Compliance API answers through true/false values from its Get effective organization settings endpoint. Opening websites in the Claude desktop app's own browser is `built_in_browser_enabled`, labeled "Built-in browser". Bringing cookies and site data into it from other browsers is `built_in_browser_data_import_enabled`, labeled "Import cookies from other browsers". Having Claude attempt CAPTCHAs and similar human verification challenges during browser work is `browser_captcha_attempts_enabled`, and having it look up and use one-time sign-in codes is `browser_sign_in_code_lookup_enabled`. Member access to Claude in Chrome appears as `claude_in_chrome_enabled`, whose label is simply "Claude in Chrome".